**What does file copying cost per sandbox pod on Kubernetes?**

*I'm sizing nodes for our self-hosted Claude Managed Agents deployment. Sandboxes run on Kubernetes, and we want agents to receive attached files and hand results back. Is there any overhead?*

Yes. With Kubernetes sandboxes, moving files in and out is the job of an additional container that has to run in every sandbox pod. It raises each pod's limits by 0.5 CPU and 128 MiB of memory, so add those amounts per pod when you plan capacity.

Copying is part of the Files API, which is in preview on self-hosted servers. It places attached files under `/mnt/session/uploads` and makes files written under `/mnt/session/outputs` available for download.